**Troubleshooting: a tunneled MCP connector doesn't show as connected in Claude Enterprise**

*Situation.* An MCP server is reached through an MCP tunnel, which exposes it to Claude on a tunnel hostname. The server uses OAuth, and you tried to connect its connector in claude.ai.

*Expected outcome.* Once you have signed in and approved access, claude.ai displays the connector as connected. That status is the sign that OAuth through the tunnel is working.

*If the sign-in page never loaded.* Look at the device first. The authorization endpoint is the URL where members sign in, and the browser is what requests it. That URL is public or sits on a corporate network, and in the second case the test machine has to be on the same network. Repeat the attempt from a device that can reach the endpoint.

*If you signed in and approved, but the status isn't connected.* Write down the symptom you saw and find it among the MCP tunnel sign-in troubleshooting entries, which are the place to diagnose a failed check.

*Before applying a fix.* The cost of a correction depends on how Claude finds the OAuth endpoints:

- With **Tunnel OAuth configuration**, a connector setting holds the URLs, and its values are fixed once the connector is added. An Owner corrects one by removing the connector and adding it again, after which each member has to reconnect.
- With edited metadata documents and an existing connector that has the setting off, wait 5 minutes so that Claude reads the metadata again at the next sign-in.